**Typed builders only? I need an extra header, Java.**

*Builder has no setter for it. Do I drop to raw HTTP?*

No. The Anthropic Java SDK is typed around the documented Claude API for convenience, but it also lets you work with parts of the API that are undocumented or that the SDK doesn't support yet. Three methods cover undocumented request parameters, one for each place that a value can go in a request:

- `putAdditionalHeader` sets an HTTP header.
- `putAdditionalQueryParam` sets a query parameter.
- `putAdditionalBodyProperty` sets a property in the request body.

For your case, `putAdditionalHeader` is the one. If you later need an untyped value in the URL's query string or in the body, switch to the matching method and keep using the same SDK client.